Kwame has made a copy of a long refactoring conversation in his TypeScript Agent SDK app. He has two questions: how does he keep talking in the copy, and can he roll the copy back to a point saved yesterday in the original?

`forkSession()`, which copies a session's transcript into a new session, returns `{ sessionId }`, the new session's UUID. Passing that value as `resume` continues the fork.

```typescript
import { forkSession, query } from "@anthropic-ai/claude-agent-sdk";

async function continueFork(originalId: string) {
  const { sessionId } = await forkSession(originalId);

  for await (const message of query({
    prompt: "Try the event-driven version",
    options: { resume: sessionId },
  })) {
    console.log(message);
  }
}
```

The answer to the second question is no. The fork doesn't include the original session's file checkpoints, so Kwame can't rewind it to a checkpoint captured before the fork.